# "I Made the Latency Change and Nothing Improved": Claude API Agent Loops

**Claude returns several tool calls per response, but turns are as slow as before.**
Parallel tool use, in which the model calls several independent tools in one response, saves time only when the application cooperates. Look for a loop that executes the calls one after another, and make it concurrent. All results belong in one user message, placed before any text. Also confirm that nothing in the code disables parallel calls. Tools that have side effects or must run in order may have to remain sequential.

**Programmatic tool calling made little difference.**
This feature has the model write one script for a run of tool calls, with no further sampling until the script ends. Its overhead is fixed, so a handful of small calls gains little. The gain is also small when each call depends on reading the result before it. The fit is a run of calls that needs no reasoning in between.

**Prefetching removed calls, yet the first words appear later.**
Prefetching means running a task's predictable first tool calls before the first model call and putting their results in the first user turn. Those results add input tokens to every remaining call, and the first call may think before producing output. Compare the typical wait and the slow tail, and track time to first visible output whenever someone waits on it.

**Subagents launched together got no cache benefit from each other.**
That is expected. Claude API requests sent at the same moment don't share a prompt cache, and concurrent subagent requests fall under this rule.